Saving a first Amplitude credential on Claude Tag's **Claude's connectors** tab makes it live immediately across all workspaces and channels, and it accepts any HTTP method at that point. An admin who wants to lock the API key and secret key down first needs somewhere to put them that no channel can reach yet. A new bundle serves that purpose, since it has no effect until places are added. Bundles are created with **Add** under **Organization settings > Claude Tag > Bundles**.